Renata sells handmade ceramics through her Nuvemshop store. She uses Claude for everyday writing, and she wonders whether there is a ready-made add-on aimed at her store platform, so that she has something more specific than general sales advice. She works comfortably in English.

The Claude marketplace lists a plugin that matches her platform: Nuvemshop Sales & CRO Skills - Automations.app. According to its listing, the plugin contains 10 skills for Nuvemshop, and they are in English, which suits the language Renata already uses.

She also notices that the listing mentions Poptin, which she has never used. The listing describes the Poptin guidance as optional. To find the plugin, Renata can open its marketplace page at https://claude.com/marketplace/plugins/nuvemshop-sales-cro-skills-automations-app or look for it by its full name.